While writing onboarding notes for a greenhouse-monitoring product, a developer lists one package per codebase: one for the PHP dashboard and one for the Rust sensor collector. Both will hand chores to an autonomous assistant. A reviewer says that each list looks one item short.

The reviewer is right. For Claude Managed Agents (beta), the install steps of these two Anthropic SDKs include a companion dependency. The PHP SDK is `anthropic-ai/sdk`, installed together with `guzzlehttp/guzzle:^7` in a single Composer command:

```bash
composer require "anthropic-ai/sdk" "guzzlehttp/guzzle:^7"
```

The Rust SDK is the `anthropic` crate, and a second command adds `tokio` with two features turned on, `macros` and `rt-multi-thread`:

```bash
cargo add anthropic
cargo add tokio --features macros,rt-multi-thread
```

The corrected notes show one line naming two packages for the dashboard, and two lines for the collector.